Marek, an automation engineer at an insurance firm, wants to write a script that reads his company's scan results without anyone opening a browser. He isn't sure what credential the script needs. His company uses Claude Security, a beta feature of Claude.ai for Claude Enterprise accounts, and programmatic access goes through the Claude Security API. The first step is to create a personal access token, which he does in Claude Security settings. With that token in hand, he can use the Claude Security API to pull findings, meaning the vulnerabilities that Claude has reported, into other tools and resolve them from there. This is a different credential from the auth token used to add repositories hosted on Git providers such as GitLab.